**Getting the full `Message` from a Ruby stream**

Streaming delivers a response in pieces, yet a program often needs the assembled `Message` object at the end, for instance to serialize it as JSON. In the Anthropic Ruby SDK, a `MessageStream` can hand it over through a call that waits until the stream is fully read. The call remains available once `stream.each` has consumed the entire stream. The method is `accumulated_message`.

```ruby
stream = anthropic.messages.stream(
  max_tokens: 1024,
  messages: [{role: :user, content: "Say hello there!"}],
  model: :"claude-sonnet-5-6"
)
puts(stream.accumulated_message.to_json)
```